Neither PHP nor Ruby needs a builder or a parameter type to set the limit on a Claude Admin API list. In both SDKs the value is passed by name, straight into `list`. A Ruby developer fetching the members of an Anthropic organization writes `client.beta.organization.users.list(limit: 10)`, and a PHP developer writes `$client->beta->organization->users->list(limit: 10)`. The named argument in each case is `limit`.